**Am I right that for a backend job where I want tight control over retries, the Zoom plugin steers me to the REST skill rather than MCP?**

You are. The AI Companion Integration guide in the Zoom plugin (Anthropic's knowledge-work-plugins repository) recommends `zoom-rest-api` for deterministic backend jobs, strict retry behavior and explicit control over endpoints. It reserves `zoom-mcp` for cases where an AI system has to discover Zoom tools and invoke them dynamically. The two aren't mutually exclusive, though. When an architecture needs stable API automation alongside AI-driven retrieval and assistance, the guide recommends using both skills.